Moving a nightly job from an older scheduler, a systems administrator finds strings like `@daily` and expressions with a seconds field and a `?` in them. She wants to paste them into the Terraform configuration for her agent's deployment.

They need rewriting first. The `schedule.cron.expression` attribute of `anthropic_beta_deployment`, in the Anthropic Terraform provider, takes a 5-field POSIX cron expression only. Extended cron syntax is not supported: that means no seconds field, no year field, and none of the special characters L, W, # and ?. Predefined shortcuts such as @daily are not supported either. A once-a-day run at midnight has to be spelled out as minute, hour, day-of-month, month and day-of-week:

```terraform
cron = {
  expression = "0 0 * * *"
  timezone   = "UTC"
}
```